According to the write-spec skill in Anthropic's product-management plugin, a product requirements document (PRD) should list 3-5 specific, measurable goals. Each one should answer "How will we know this succeeded?" The list should separate user goals, what users get, from business goals, what the company gets. Goals are to be outcomes rather than outputs, and the skill's example is "reduce time to first value by 50%" instead of "build onboarding wizard".